**GitLab's Claude for Work pilot: results beyond the headline numbers**

GitLab's initial pilot of Claude for Work, the Claude Enterprise plan, produced three results in addition to its satisfaction and productivity figures, according to Anthropic's case study. Teams saved significant time on content generation and on responses to RFPs (requests for proposals). Collaboration and skill sharing across teams improved. Team members also became more likely to take on complex tasks.